Commit first, then ask for the final review. An advisor call takes time, and a session that ends during it keeps a written, saved, or committed deliverable but loses an unwritten one. Finishing is one trigger for consulting the stronger model; the others are recurring errors, an approach that won't converge, results that don't fit, and a contemplated change of approach. These triggers are set out in the Haiku coding block, a system prompt for Claude Haiku 4.5 executors on the Claude API's advisor tool (beta).